Display code for screenshots, plots or source PDFs is not something an eval runner for a Claude app has to contain. In the claude-api skill, the runner records each artifact as an attachment and stops there. What the user sees next depends on the report. With the lite one, nothing is rendered: the user follows a link to the trace file and opens the referenced paths by hand. Rendering of input documents and images, computer-use screenshots, generated HTML or SVG and model-written files comes prebuilt in the full viewer, `build-report.mjs`.